Last week Kwame tested the prompt for his language school's Claude-based tutor: he ran his sample questions through it, had the replies scored, and wrote down the average. Today he thinks a more specific instruction would help, and he is tempted to ship the edit straight away.

The fifth step of a prompt evaluation workflow, change the prompt and repeat, covers this moment. With a baseline score established, Kwame modifies the prompt and then runs the entire process again. He merges his evaluation dataset of sample questions into the revised prompt, sends each completed prompt to Claude, feeds the question-answer pairs through the grader that scores them, and averages the results. Setting the new average beside the baseline shows him whether the edit improved performance.